Verifying a market insight means being able to see where it came from. In Claude, the connector that supplies traceable citations to Euromonitor International's material for this purpose is Euromonitor Passport. A user asks a market question in ordinary language, and the reply rests on the proprietary data and expert analysis held in Passport, with citations that allow each insight to be checked there.